**My images are already online. Do I really have to download and encode them before Claude can look at them?**

You don't. The Claude Messages API has a `url` source type for images, so the image block can simply carry the address. In Python:

```python
image_block = {
    "type": "image",
    "source": {
        "type": "url",
        "url": "https://platform.claude.com/docs/images/vision-example.jpg",
    },
}
```

Compare this with Anthropic's example of the `base64` source type, where the code fetches the picture, encodes it, and fills in `media_type` and `data`. The URL version has neither of those fields: its `source` holds just `type` and `url`, and your program does no fetching or encoding. Place the block in the `content` array of a `user` message, next to a text block with your question.